**We've been logging every Claude API response for months, mostly out of habit. Is any of that useful now that people are grumbling about wait times?**

Very likely, provided the logs hold per-call timestamps and the `usage` object from each call. That pair is the cheapest source of real latency numbers for your application, and reading logs you already have adds nothing to your API bill.

Roll the entries up per task instead of viewing each call alone, since the goal is a shorter time per completed task and one task can involve many model calls. These logs are actual timing, so the seconds you get from them can be quoted as measurements. Read the code next for what logs can't show, and leave a billed baseline run for last.